**Do agents on Claude have to use Managed Agents?**

*The name suggests that anything agent-like belongs on Claude Managed Agents and the Messages API is only for chat. Correct?*

No, both can serve agent work, and they suit different cases. The Messages API gives you direct model prompting access, so it is the best fit when you write a custom agent loop yourself or need fine-grained control. Claude Managed Agents is a pre-built, configurable agent harness, and it runs in managed infrastructure. Its strengths are long-running tasks and asynchronous work. Ask yourself which description matches the project: if you want to own the loop, build on the Messages API; if the job runs long or asynchronously, look at Claude Managed Agents.